**Ordering Claude apps gateway policies for plugin marketplaces**

*Q: I made a broad policy for everyone in the Claude apps gateway and a narrower one for my beta testers that adds one extra marketplace. I figured testers would get both sets in Claude Code. They don't. Why?*

Two behaviors explain it. By default the gateway applies only the first policy that matches a user, so if the broad policy comes first, your testers match it and never reach theirs. Define one policy per group and order them so that every user hits their own group's policy first.

Second, the `extraKnownMarketplaces` maps, which register plugin marketplaces, are not merged across policies. The testers' policy has to list every marketplace they need, including the ones that also appear in the broad policy.